**Response fields of Get file metadata**

Get file metadata, the Claude Compliance API endpoint `GET /v1/compliance/apps/chats/files/{claude_file_id}`, returns nine fields: `id`, `claude_chat_ids`, `created_at`, `filename`, `md5`, `message_ids`, `mime_type`, `purview_sensitivity_labels` and `size_bytes`. An example 200 response, which shows every field except `purview_sensitivity_labels`, looks like this:

```json
{
  "id": "claude_file_xyz789",
  "filename": "quarterly_report.pdf",
  "mime_type": "application/pdf",
  "size_bytes": 1048576,
  "md5": "5d41402abc4b2a76b9719d911017c592",
  "created_at": "2024-01-15T10:30:00Z",
  "message_ids": [
    "claude_chat_msg_abc123"
  ],
  "claude_chat_ids": [
    "claude_chat_def456"
  ]
}
```